`anthropic-beta` is the header in which Claude API callers name the betas they use, and a proxy, gateway or library should pass it on exactly as received. The same goes for `thinking.block_binding`, a setting tied to preserved thinking and to the `thinking-binding-controls-2026-08-01` beta. A caller's header might read:

```
anthropic-beta: thinking-binding-controls-2026-08-01
```

If the intermediary drops that header but still sends the setting along, the API answers with a 400 error.